# Writing the runbook line that brings the server back

An events-ticketing company scales its agent servers up for on-sale days and down afterward. A new hire is filling in the runbook entry for switching self-hosted Claude Managed Agents on Kubernetes to the next release, at the point where servers have been scaled to zero and the backup is done.

The server upgrade is run from the top directory of the new release's archive, where the copied server values file sits:

```bash
helm upgrade cma-server kubernetes/server/chart --namespace cma-server -f cma-server-values.yaml --wait
```

This company needs an exception written beside it. With autoscaling in use, the usual `helm upgrade` doesn't start servers that were stopped. The separate two-step procedure for autoscaled servers is what starts them. The runbook should also add `--timeout 30m` if the database is larger than a few gigabytes.